A member of a Harvest account who asks Claude for another member's time, or for a money figure that their role hides, cannot read it this way. The reason is that requests run as whoever is signed in, and both reading and changing are bounded by that person's role and permissions in Harvest. This is how the Harvest plugin in the Claude marketplace handles access.